Exposure dollars after model review must never exceed the tier-1 floor in Anthropic's Claude for Healthcare fraud-detection skill, and a dollar audit verifies the rule "post-adjudication exposure ≤ tier-1 floor, always". The constraint fits what the model-based judge is permitted to do. Dismissing a finding is allowed, and so is downgrading one. Creating a new finding is not, and neither is altering a dollar value. These limits govern Adjudicate, the skill's second stage, which follows the deterministic Detect stage.